# Worked Example: Building a Quiet-Customer List

The review-reputation skill in Anthropic's Small Business plugin illustrates its churn method with three customers in `churn-signals.md`. For a customer with three or more orders or jobs, the normal interval is the median gap between that customer's own orders. A current gap above 2× that interval means "quiet", and above 3× means "gone".

| Customer | Normal interval | Current gap | Read |
|---|---|---|---|
| Dana R. | 3 months | 7 months | Quiet — worth a call |
| Kirby St. LLC | 12 months | 13 months | Normal — leave alone |
| M. Alvarez | 6 weeks | 5 months | Gone — win-back |

Dana R.'s seven months exceed her quiet line of six months but not her gone line of nine. M. Alvarez's five months are past the gone line of eighteen weeks. Kirby St. LLC has the longest silence yet is normal, which shows why the skill avoids a company-wide average: such an average fills the list with contented annual customers.

Ranking comes next. Claude is told to order the list by past value rather than by length of silence, since an owner has time for fifteen conversations, not two hundred. Lifetime spend is the most useful measure, followed by order frequency and then most recent order size; Claude uses what the connected data supports and names the measure chosen.

One pairing overrides that order. Anyone who left a negative review and then stopped ordering goes to the top regardless of value, as the most winnable case, because the fix is already known.

Segment then shapes the approach. High-value customers usually get a personal call with no offer up front if they left a bad review, or an owner's note naming the last job if they did not. Mid-value seasonal customers get a timely reminder without a discount, and low-value one-time buyers get a single low-cost offer.